**Letting Zoom RTMS change languages mid-transcription**

Automatic language switching during transcription is available in Zoom RTMS without any extra setting, per the data types reference that ships with the rtms skill of the Zoom plugin (knowledge-work-plugins, Anthropic's repository). Two forms of the transcript media handshake allow it: one that omits the Language Identification flag entirely, and one that turns the flag on explicitly. That flag is the boolean `enable_lid`, and the explicit form looks like this:

```
enable_lid: true
```